The `anthropics/claude-agent-sdk-demos` repository is a collection of demo applications written by Anthropic. Each application shows a different way to build AI-powered software with the Claude Agent SDK, with examples that include an email assistant, a multi-agent research system, a chat UI and a resume generator. Anthropic intends these demos for local development only. They should not be deployed to production, and they should not be used at scale.